CorralData is described in its Claude marketplace listing as a HIPAA-compliant AI analytics platform. According to that listing, the platform unifies 600+ data sources into a single source of truth. The kinds of sources it names are EMRs (electronic medical records), CRMs (customer relationship management systems), ad platforms, POS (point-of-sale) systems and billing systems.